`FDA-Clinical-Protocol-Template.md`, the protocol template in the clinical-trial-protocol skill of Anthropic's anthropics/healthcare repository, lists several benefits of its use in its preface. It says it will help investigators think through the scientific basis of their assumptions, minimize uncertainty in the interpretation of outcomes, and prevent loss of data. The preface also states that a common protocol structure and organization will facilitate protocol review by oversight entities.